# Code Review: A Release Script for a Claude Enterprise Plugin

A teammate at a Claude Enterprise organization submitted this shell script, which calls Create Plugin Version in Claude's Plugins API to upload a new version of an organization-owned Plugin:

```bash
curl https://api.anthropic.com/v1/organizations/plugins/$PLUGIN_ID/versions \
    -H 'Content-Type: multipart/form-data' \
    -H "Authorization: Bearer $ANTHROPIC_API_KEY" \
    -F 'files=@code-review-helper.zip'
echo "Members now have the new version"
```

**The part name is wrong.** This endpoint takes the same `multipart/form-data` body as creating a Plugin: file parts plus an optional `release_notes` field. On the wire each file part is `files[]`. The API does not read a part named `files`, so the archive above would be ignored.

**No version header is sent.** The `anthropic-beta: ce-plugins-2026-09-01` header can be left off, but a request that leaves it off must include `anthropic-version`. The script has neither.

**Confirm the key.** `$ANTHROPIC_API_KEY` needs to hold an Admin API key with the `write:plugins` scope, which is the credential this endpoint accepts.

**The final message claims too much.** A new upload becomes the version served to members only when the Plugin's served version has not been pinned. What comes back is the stored version, which does not settle the question. The script should read the Plugin back before reporting what it serves.

```bash
curl https://api.anthropic.com/v1/organizations/plugins/$PLUGIN_ID/versions \
    -H 'Content-Type: multipart/form-data' \
    -H 'anthropic-version: 2026-10-21' \
    -H "Authorization: Bearer $ANTHROPIC_API_KEY" \
    -F 'files[]=@code-review-helper.zip'
echo "Upload finished; read the Plugin to see the served version"
```